**Updating error-logging code for Anthropic Python SDK v1**

After moving his invoicing tool from `0.x` to v1 of the Anthropic Python SDK, Hassan finds that a helper which logs failed calls still annotates the response as `httpx.Response`. He fears that every attribute access needs rewriting.

The attributes are exactly as before; the types now come from `httpx2`, the fork of `httpx` that v1 is built on. This holds for `APIStatusError.response`, `APIConnectionError.request`, `response.http_response` / `.headers` / `.url` on raw responses, and the `response=` argument that custom `http_client` event hooks receive.

Only `isinstance` checks and type annotations naming `httpx.Response`, `httpx.Request` or `httpx.Headers` must switch to `httpx2`. Hassan changes one annotation:

```python
import anthropic
import httpx2


def log_failure(err: anthropic.APIStatusError) -> None:
    response: httpx2.Response = err.response
    print(response.status_code, response.headers.get("request-id"))
```